**Isn't `upstream.allowed_ips` additive? I thought private addresses always stay allowed on the tunnel proxy.**

It's a replacement. The Claude Enterprise MCP tunnel proxy allows the RFC 1918 private ranges by default, and that default is gone once you set `upstream.allowed_ips`. Because all routes share the proxy settings, a list holding only the new server's range would leave your other servers' addresses outside the allowed ranges. When a route uses an address outside the allowed ranges, build the list from two parts: the narrowest range that covers the new address, and the ranges your other MCP servers use, private ones included.